**Compliance API under the unified HIPAA configuration**

The Compliance API reads chat activity, and local Claude Code and Cowork sessions for up to 30 days, or for the organization's retention period if that is shorter. It also reads cloud sessions. Under the unified HIPAA configuration on Claude Enterprise plans, two conditions apply: the Compliance API must be on for the organization, and Claude Code sessions aren't captured while the organization has zero data retention (ZDR) for Claude Code.